Attaching a memory store to a Claude Managed Agents session (beta) also changes the system prompt. A memory store is a collection of text documents that persists across sessions and is mounted as a directory in the session's sandbox. For each such mount, the platform automatically adds a descriptive note to the system prompt, and that note tells the agent where to look.